Almost every company builds tooling on top of GitHub to improve it for teams, a practice that Graphite co-founder Tomas Reimers called "the open secret in dev tools." Most engineering teams struggle with basic GitHub workflows, and without proper tools developers wait hours or days for review feedback, whereas Google, Facebook and similar big tech companies have sophisticated internal tools. This account of code review as a critical bottleneck comes from Anthropic's customer case study on Graphite.